**System prompt, `speed`, web search and citations changes**

Four changes to a Claude API request share the same effect on prompt caching: editing the system prompt content, changing `speed`, toggling web search, and toggling citations. Each keeps the tools cache, which holds the tool definitions rendered first in the prompt. Each invalidates the system cache and the messages cache below it. A conversation that switches citations on midway, for example, still has its cached tools but loses its cached system prompt and history.